Three consecutive weeks moving the same way is what it takes before a trend in cost per result (spend per measured outcome, such as a lead) counts as real. An ad variant is named the winner only when each variant has 1,000 impressions and 15 results. A campaign can be paused once it reaches either 50 results or 30 days, whichever arrives first. These minimums exist because small accounts produce noisy numbers, and they come from the diagnostics reference of the ad-manager skill in Anthropic's Small Business plugin.